# Design note: what a Bedrock session captures, and when

In Claude Managed Agents on Amazon Bedrock (beta), several values in a session object describe a moment in time. A dashboard or cache built on the response of `POST /anthropic/v1/sessions` needs to know which moment each one reflects.

**The session's agent reflects session creation.** The `agent` field is a copy that belongs to the session. It contains the agent's `id`, `name`, `description`, `model`, `system`, `mcp_servers`, `skills`, `tools` and `multiagent`. To show which agent version a session came from, read `agent.version`.

**A thread's agent reflects thread creation.** A session thread is what a coordinator agent spawns in a multiagent setup. The `BetaManagedAgentsBedrockSessionThreadAgent` object is the resolved agent definition for one such thread, captured as a snapshot when the thread is created. Its `version` names the agent version that the snapshot was taken from. The snapshot leaves out the multiagent roster, so code that lists roster members must read them from the session's `agent`.

**Memory store labels reflect session creation.** For a `memory_store` resource, `name` and `description` are copied from the memory store at the time the session is created. A display should label them that way. When the store has no description, `description` is an empty string rather than null, so a null check will not detect that case.

**The resource list is final.** The `resources` of the session's sandbox cannot be changed after the session is created. An interface should collect every memory store, S3 folder, S3 object and sandbox path before sending the create request, and it should offer no control for adding or removing resources on an existing session.